The trade-study-report skill in the Claude for Manufacturing plugin begins its sensitivity analysis by asking whether the winner changes. The method is to recompute the trade study's ranking at each weighting in the plausible range, the set of criterion weights a reasonable reviewer would consider. If the same option wins throughout, the skill calls that "a strong, defensible recommendation" and says the memo should state this plainly.